SEP-1319, the Model Context Protocol (MCP) proposal created on 2025-08-08 (status Final), replaced the inline style of definition. In that style, an RPC method definition contained the full structure of its parameters. The `tools/call` request looked like this in TypeScript:

```ts
export interface CallToolRequest extends Request {
  method: "tools/call";
  params: {
    name: string;
    arguments?: { [key: string]: unknown };
  };
}
```

The `name` field and the optional `arguments` field sit directly inside `params`, with no named type of their own.